`tunnel-setup` and the old connect token Secret leave a Helm cluster at separate points in the cleanup after a Claude Enterprise MCP tunnel domain or ID fix. Any `tunnel-setup` Secret is deleted in step 1, which is always done and in which an Owner revokes the setup tokens for the correct tunnel. The old connect token Secret waits until step 4 and is deleted only when a new connect token replaced it.